**Q: My Zoom Meeting SDK app on Linux returns a 401. A teammate says a clock problem could be behind it. Is that plausible?**

Your teammate is right that it's one candidate. The fast decision tree in the Zoom plugin's Meeting SDK Linux preflight runbook, part of a Claude plugin in Anthropic's knowledge-work-plugins repository, maps 401 or signature errors to three likely causes: the backend signature claims, time skew, or an app credentials mismatch. The signature in question is the Meeting SDK signature/JWT that your backend generates, and the app credentials are the Meeting SDK Client ID and Secret. Check all three, since the decision tree lists them together for this symptom.